**Can I give the new unified Claude experience to just one custom role and leave the org-wide switch off?**

No. On Claude Enterprise plans, the role-level capability only works when the organization setting, Chat and Cowork unified in Organization settings > Capabilities, is also on. Be aware of what flipping that switch does: everyone with the User, Admin, Owner or Primary Owner role gets access once it's on. Members on a custom role get the experience, which merges chat and Cowork into one conversation, only if their role includes Chat and Cowork unified. So roles narrow access among custom-role members, but anyone on one of those four built-in roles who shouldn't have it needs to be moved to a custom role first.